Before a brief, a statement of facts, a board memo, an outside counsel deliverable or any other external work product relies on how a timeline rated or flagged an event, counsel has to check that rating. The 🔴/🟡/⚪ significance tags and the 🔒 privilege flags count only as first-pass reads, and they require `[SME VERIFY]`, which signals that counsel's judgment is needed. That condition is printed in the working chronology, the default document produced by `/chronology` in the litigation-legal plugin of Anthropic's claude-for-legal GitHub repository.